A commercial counsel learns that the Deputy GC read her vendor review, but the CFO, whom the same review flagged on another finding, never saw it. She wants to catch such gaps before she writes to the business team.

The stakeholder-summary skill in the commercial-legal plugin of Anthropic's claude-for-legal repository has a step for this, called escalation-fan-out reconciliation. One contract review can name several escalation targets, meaning approvers, across different findings: for example the Deputy GC, CISO, Privacy Officer, CFO and business owner. The plugin's `escalation-flagger` skill routes only one finding at a time. Without reconciliation, one approver may see the memo while the other four never do.

Before producing the business summary, Claude is therefore told to read the review memo, count the approvers named, count the escalations actually routed, and compare the two numbers.